Job candidates using Hannah's interview platform sometimes click the camera button and get no feedback when it fails to turn on. She wants the button to reflect what really happened on their own device.

For the local camera, the Zoom Video SDK for Web offers `video-capturing-change`, which fires when the local video capture state changes. Its `state` is `'Started'`, `'Stopped'` or `'Failed'`. A similarly named event, `video-active-change`, serves a different purpose: it fires when video becomes active or inactive, and carries a `state` of type `VideoActiveState` together with a `userId`.

```typescript
client.on('video-capturing-change', (payload: {
  state: 'Started' | 'Stopped' | 'Failed';
}) => {});

client.on('video-active-change', (payload: {
  state: VideoActiveState;
  userId: number;
}) => {});
```

Hannah shows the candidate an error message when `video-capturing-change` reports `'Failed'`.